Claude Approvals (beta) makes model calls to evaluate an organization's GitHub pull requests, including runs of the custom classifiers that its repositories define. These calls sit outside Inference hooks, the Claude Enterprise feature that sends governed requests to an AI security server for a verdict. The pull request content, classifier prompts, and tool calls in them aren't sent to the endpoint.